**Q: On my Mac, what name do Claude Code's background agents go by in Privacy & Security? And will I have to grant their permissions again after each upgrade?**

Look for the entry named "Claude Code". Version 2.1.153 of Claude Code, released May 28, 2026, made background agents on macOS appear under that name in Privacy & Security.

The release also addressed your second concern: background agents began keeping their permission grants across upgrades, so a grant you gave carried over when Claude Code was upgraded. Both parts of this change were specific to macOS. If you see something different, run `claude --version` and check whether your installation predates 2.1.153.